**Pre-flight checklist: giving a Managed Agents job access to live websites**

Run through these items before starting a Claude Managed Agents session (Python SDK, `client.beta`) whose task depends on data from the web.

**1. Does the job really need the web?** If not, leave both web tools off in the agent's `agent_toolset_20260401` entry. Tools are switched individually in `configs`, and the toolset's permission policy sits in `default_config`:

```python
{
    "type": "agent_toolset_20260401",
    "default_config": {"permission_policy": {"type": "auto"}},
    "configs": [
        {"name": "web_fetch", "enabled": False},
        {"name": "web_search", "enabled": False},
    ],
}
```

**2. If it does, are both tools on?** Reading live data such as today's prices requires `enabled` to be true for `web_search` and for `web_fetch`.

**3. Which networking mode does the environment use?**

| | `limited` | `unrestricted` |
|---|---|---|
| Web tools reach | Only hosts in `allowed_hosts` | Not confined to a host list |
| Sandbox | Can also reach each listed host | Has full egress |
| Fits when | The sites are known beforehand | The sites cannot be listed in advance |

**4. Under `limited`, is every site listed?** With no hosts in `allowed_hosts`, enabled web tools come back without a page or a search result.

**5. Is each listed host acceptable for the sandbox too?** Adding a host opens it to the sandbox as well as to the two web tools.

**6. Under `unrestricted`, has the job's owner agreed?** The mode opens outbound traffic for the whole sandbox, not only for searching and fetching. Present it with that warning, and let the user make the choice.

**7. Under `unrestricted`, is the sandbox clean?** Keep secrets and sensitive files out of it.